Partners at a small law firm ask Helen to write the firm's rules for using AI tools. She has a blank page and would prefer to begin from what professional bodies have already published.

Anthropic's `ai-governance-legal` plugin, in the claude-for-legal repository, includes a command for this:

```
/ai-governance-legal:policy-starter
```

It produces a first-draft firm AI usage policy sourced from published model policies: ABA, state bars, ILTA, CLOC, NIST, the EU AI Act and peer policies. The draft is adapted to the practice profile, the record of the team's positions that the plugin writes during its cold-start interview. The README describes the result as a "draft for attorney review, not a finished policy", so Helen or another lawyer at the firm reviews and verifies it before it is adopted.